An astronomy club's night-planner suggests telescope targets using Claude Opus 5 on the Claude API. Its author never configured how hard the model should think, and assumes that upgrading to Claude Opus 5.6 leaves every unstated setting as it was.

The size limits do carry over: both models have a 1M-token context window and 128K max output. The thinking behavior changes in two ways.

First, the effort parameter, which steers how much the model thinks, has a different default on the Claude API. It is `high` on Claude Opus 5 and `medium` on Claude Opus 5.6, so the planner's requests, which omit it, drop to `medium` after the switch.

Second, adaptive thinking, in which the model decides how much to think, is always on in Claude Opus 5.6.

The author should rerun sample nights on Claude Opus 5.6 and decide whether to set effort explicitly.